The `vault_ids` array on session create is the last of three steps for giving a Claude Managed Agents (beta) session access to vaulted credentials, the secrets Anthropic stores and injects for the agent. First comes `client.beta.vaults.create(...)`, the SDK method that makes the vault. Next, `client.beta.vaults.credentials.create(...)` adds credentials to it. The vault's ID, which starts with `vlt_`, then goes into the session request:

```json
"vault_ids": ["vlt_..."]
```

You may keep one vault per tenant or user, or a single shared vault.